Signing should happen on the backend, and a macOS app prepared for desktop distribution should handle its runtime tokens somewhere other than checked-in configuration files. Both pieces of advice for Zoom Meeting SDK developers come from the notes of the macOS Meeting SDK environment variables reference, a file in the Zoom plugin under `partner-built/zoom-plugin` in the anthropics/knowledge-work-plugins GitHub repository.